To find outstanding and overdue revenue, a user who bills through Sequence can have Claude review invoices. The invoice tools available for this include `getOutstandingInvoices`, `listInvoices` and `getInvoice`. They come with the Sequence connector for Claude, a Claude marketplace listing for billing, invoicing and revenue data, where invoice tracking is one of the key features.